An organization can give a whole plugin marketplace one default installation setting, the setting that says which members a Plugin is for. Any Plugin in that marketplace lacking its own setting then takes the default as its organization-wide setting, and so do Plugins that arrive afterward. This works for marketplaces the organization itself owns. In the Claude API's beta Organization reference the operation is Update Plugin Marketplace, and the same path read with `GET` is Get Plugin Marketplace, which looks a marketplace up by ID.

```
POST /v1/organizations/plugin_marketplaces/{marketplace_id}
```